**A Measurement Calendar for a Claude Ticket Router in Production**

Some success criteria for Claude-based support ticket routing are checked on a schedule, some after a change, and some as tickets close. Choose the exact intervals with your support team.

**Periodically: classification consistency.** Keep a set of standardized inputs and run it through the model at intervals. The question is whether similar tickets receive the same classification as time passes. Reliable routing depends on this, and the goal is a consistency rate of at least 95 percent.

**Regularly: bias mitigation.** Audit routing decisions for potential bias across customer demographics. Compare routing accuracy among all customer groups, and aim for the results to fall within 2–3 percent of one another.

**When categories or ticket patterns change: adaptation speed.** Introduce the new ticket types and track how long it takes to reach satisfactory accuracy on them. More than 90 percent is one example of a satisfactory level. The suggested goal is to get there within 50–100 sample tickets.

**As tickets close: customer-facing outcomes.** First-contact resolution rate is the percentage of tickets solved in the first interaction with the customer. Industry benchmarks typically run from 70 to 75 percent, and top performers post 80 percent or higher. Customer satisfaction (CSAT) scores reflect how happy customers are with the support process and often come from post-interaction surveys. Aim for 90 percent or higher; top performers often reach at least 95 percent.

The first three entries are standard criteria for routing with an LLM such as Claude. The two customer-facing outcomes might be useful under any routing method.